An escape-room company runs a hint bot at each venue, with one Claude workspace per city. Ravi passes a different workspace ID into Terraform for each run and keeps the same workspace-scoped Developer API key. Every city but one fails with an error.

In the Anthropic Terraform provider on the Claude API, the credential determines the workspace, and the `workspace_id` argument verifies it. Ravi's key always acts in the workspace that it's scoped to, so any other ID is a mismatch and the provider stops.

He has two routes. One is a credential per city that acts in that city's workspace, with `workspace_id` left in as the check. The other is the single exception: a personal or service account key scoped to the organization acts in whichever workspace `workspace_id` names. If such a key can't use the named workspace, the provider stops with an error there too.